**Project-to-project messaging in Claude: is that a finished feature that only Max subscribers get?**

No on both counts. Messaging between projects, which lets one Claude project send messages to your other projects, is in beta, and Anthropic says it may change during the beta. Max is one of three eligible plans: the feature is available on Pro, Max, and Ultra, for individual accounts, in the Claude apps. Anthropic's Claude changelog gave these terms when it announced the feature on December 22, 2026.